**First day with the Anthropic Java SDK. What's the general pattern for calling the Claude API? Do I write the JSON and parse the reply myself?**

You do neither by hand. The pattern has two steps: build an instance of a `Params` class, which describes the request, then pass it to the client method that corresponds to it. When the reply arrives, the SDK deserializes it into an instance of a Java class.

Messages show the pairing. `client.messages().create(...)` accepts a `MessageCreateParams` and gives back a `Message`:

```java
AnthropicClient client = AnthropicOkHttpClient.builder()
    .fromEnv()
    .build();

MessageCreateParams params = MessageCreateParams.builder()
    .maxTokens(1024L)
    .addUserMessage("Hello, Claude")
    .model(Model.CLAUDE_OPUS_5_6)
    .build();

Message message = client.messages().create(params);
```

The `message` variable holds the API's response as a Java object.